**We read that project tags were out, so we deleted the beta header from our shared HTTP client. Now tag calls to the Claude Admin API come back `404`. Coincidence?**

The deleted header explains it. The Admin API endpoints for project tags on Claude Platform are in beta, and they need the beta header `ce-project-tags-2026-10-09` on every request. When a request lacks that header, the API answers with a `404` error, which can look as though the URL is wrong.

Put the header back in the shared client so that each call carries it, whether the call lists tag keys or sets tags on a project. Sending it once isn't enough. If `404` errors continue on all requests afterward, check whether the Admin API key is for a parent organization and whether your organization has access to project tags.